The localization demo in Anthropic's computer-use-best-practices quickstart (claude-quickstarts repository) is a minimal starter for click-style localization, meaning finding the point in an image that matches a description. Its aim is to make the resize/rescale pipeline concrete, and the whole flow is about 100 lines in `dev_ui/localization_demo/server.py`.

```bash
python -m uvicorn dev_ui.localization_demo.server:app --reload --port 8001
# open http://127.0.0.1:8001
```

The user uploads any image and types a description of the target. The page then displays the original and resized images next to each other, each with a marker.